Listing Skills is only half of the setup when calling Claude through the Messages API. Agent Skills, Claude's packaged instructions and resources, execute in the container that belongs to the code execution tool, which means the tool has to be part of the request. The other half identifies which Skills to use: give each one's `type` along with its `skill_id`, and place those entries in `container.skills`.